MCP 2026-07-28, the Model Context Protocol spec released on July 28, 2026, would help developers bring more applications to Claude, Anthropic said that day. It credited the stateless core, standardized extensions and hardened auth, and expected a lower-friction, more consistent end-user experience. Anthropic added that it would keep investing in MCP as an open standard alongside the community, and in Claude features that make MCP more accessible and effective in production.